**Where do judge reasoning, the model id, latency and a screenshot go for a single run in hillclimb's state.json?**

All four are optional fields on `RepResult`, the record of one repetition in the hillclimb state schema (v2). `explanation` maps each metric id to the judge's rationale string. `model` holds the id of the model that produced the rep, taken from the response. `perf` maps perf field ids, such as `latency_s` or `out_tokens`, to numbers. `attachment` is a relative path to an output screenshot for that rep, given as a single string.

```json
{
  "scores": { "layout": 8 },
  "explanation": { "layout": "Clear hierarchy, cramped footer." },
  "model": "<model id from the response>",
  "perf": { "latency_s": 4.2, "out_tokens": 512 },
  "attachment": "shots/case-1-rep0.png"
}
```